# Code review: a team's Claude Code setup after version 2.1.347

A teammate's pull request adds shared Claude Code configuration. These comments check it against Claude Code 2.1.347 (December 14, 2026).

**Setup script**

```bash
export CLAUDE_CONFIG_DIR="$HOME/work-claude"
```

*Comment:* A breaking change in 2.1.347 stopped `~/.claude` instructions from loading when this variable is set. To keep them, add this line to the `CLAUDE.md` in the new directory:

```
@~/.claude/CLAUDE.md
```

Then link that directory's `rules`:

```bash
ln -s ~/.claude/rules "$CLAUDE_CONFIG_DIR/rules"
```

**Custom command**

```
Look up ticket ID$1
```

*Comment:* In skills and commands, the release made a `$N` that follows one or two capitals stay as written, so `ID$1` will reach Claude literally. Use `$ARGUMENTS[1]` instead:

```
Look up ticket ID$ARGUMENTS[1]
```

**Bazel config**

*Comment:* The release changed Claude's `PATH` for its new `rm` check, which refuses to delete targets such as your home folder. We're on Bazel 8, so it may rebuild as a developer and Claude take turns. This can affect Bazel 8 or earlier. If it happens, set both flags in Bazel's config:

```
--action_env=PATH=<your PATH>
--host_action_env=PATH=<your PATH>
```

**Contributor guide**

> Run `/code-review` to review your whole git-town stack.

*Comment:* This is out of date. With no target, `/code-review` was changed to cover only the current branch of a Graphite or git-town stack. For the full stack, the guide should say `/code-review origin/main...HEAD plus uncommitted changes`.